**Q: Signatures and defaults for the filtering helpers in single-cell-rna-qc's `qc_core.py`?**

The `qc_core.py` module of the single-cell-rna-qc skill, part of Anthropic's Bio-Research plugin, includes these three functions, where `adata` is the AnnData object holding the single-cell RNA-seq data:

- `filter_cells(adata, mask, inplace=False)` applies a boolean mask to filter cells.
- `filter_genes(adata, min_cells=20, min_counts=None, inplace=True)` filters genes by detection.
- `print_qc_summary(adata, label='')` prints summary statistics.

Note that the `inplace` defaults differ: `False` for `filter_cells` and `True` for `filter_genes`. The skill's examples accordingly assign the result of cell filtering to a new variable, as in `adata_filtered = filter_cells(adata, ~high_mt)`.